A cloud administrator is drawing an architecture diagram for his company's Claude Code rollout on Microsoft Foundry. He needs to place the box for the reused, already processed context and has pencilled it inside Azure by default.

That placement may be wrong. Claude Code's prompt cache is server-side and lives in whichever infrastructure serves the model. On Microsoft Foundry, this depends on the deployment's hosting option:

- **Hosted on Azure** deployments are served on Azure infrastructure.
- **Hosted on Anthropic** deployments are served on Anthropic's infrastructure.

He should check which hosting option the deployment uses and draw the cache there. Using Foundry does not by itself settle the location. If the company runs deployments of both kinds, each one caches where it is served. Under either option, cache entries expire after a period of inactivity.